An auction house uses a cataloguing tool that drafts lot descriptions on the house's own Claude bill. The tool's developers plan to request a broader permission the day before a major sale, reasoning that a failure would leave things as they are.

That assumption doesn't hold for Linked billing, which is in beta on Claude Platform. A change of scopes, such as adding `offline_access` to `billing:attribution`, makes the code exchange end the earlier connection and create a new one. If the exchange fails with a 5xx response, the earlier connection might have ended already. Requests billed to the auction house are then refused until a new exchange succeeds.

Recovery needs the customer to approve again with the new scopes, and to be unlinked and linked again if that exchange returns `invalid_grant`. A quieter week, with the house's approver reachable, suits the change better.